**Decision guide: when the Auxi plugin for Claude applies**

The Auxi plugin, listed in the Claude marketplace, is for working on PowerPoint presentations through auxi. It pairs the auxi connector with a skill, named "auxi", that teaches Claude which tool answers which request. Three questions settle whether it fits a given job.

**1. Does the job concern PowerPoint?**
If the request involves a presentation, a deck, slides or a .pptx file, it is within the range that the skill's description gives. Those four terms are the ones the description uses to mark out a PowerPoint request.

**2. Does the size of the job matter?**
According to the skill's description, it does not. The instruction is to use the skill for any PowerPoint request, "even a small one". Aligning is one task that the description mentions by name, so a single alignment fix qualifies just as a request about a whole deck does.

**3. Is the auxi add-in running in PowerPoint?**
If it is, the condition that the listing sets for most of the plugin's tools is met. If it is not, most tools lack something they need, since the listing says the add-in must be running in PowerPoint for most tools. In that case the step to take is to get the add-in running in PowerPoint and then make the request.

A PowerPoint job of any size, with the add-in running, is the case that the Auxi plugin is described as serving.